# How to begin a version upgrade with the code-modernization plugin

The code-modernization plugin for Claude Code lives in Anthropic's `claude-plugins-official` repository on GitHub. These steps follow the features that its changelog lists for version 1.0.0.

**1. Install it.** Inside Claude Code, run:

```
/plugin install code-modernization@claude-plugins-official
```

Each release of the plugin carries a new number in `.claude-plugin/plugin.json`, and Claude Code offers you an update only when that number changes.

**2. Go through the front door.** Open a folder for the work and type:

```
/code-modernization:modernize
```

This command asks one time what you want done and saves the answer in `analysis/<system>/INTENT.md`. It then lays out the road ahead and hands you the exact command to run first. If your code sits elsewhere, pass `--source <path>`, which links the code so that nothing has to be copied.

**3. Run the uplift if you are staying on the same technology.** A same-stack move goes from one version of a technology to another version of that technology, and `modernize-uplift` is the command for it. It catalogs what changes between the two versions, records a measured baseline, migrates a single pilot unit, and then migrates the remaining units by playbook.

**4. Read the report.** The plugin produces `REPORT.html`, a single page that works offline. It holds the proof (the evidence on whether the new code behaves like the old), the rules, the map, and a next step you can copy.

The README warns that some steps start many agents at once, so a large system brings real usage. It advises starting with one module or one unit as a pilot instead of the whole estate.